**URL mode elicitation on MCP servers that are not web-accessible**

URL mode elicitation directs a user from a Model Context Protocol (MCP) client to an external URL, and the MCP server has to verify who opens it. A session cookie is the usual tool for this, but some servers are not accessible via the web and may be unable to use one. Under MCP version 2026-07-28, such a server must use a different mechanism to establish that the user opening the elicitation URL is the same user for whom the elicitation was generated.